Extending the list of codes for a category and labeling a claude.ai project are separate Admin API tasks in Claude Enterprise's project tags beta, and each refers to the category differently. To put a new code on the `cost_code` list, pass an identifier like `tkey_011CApj74oBi3YEPAowfXi4W`, found in the tag key's `id` field. To apply or take off a project's label, pass the plain name `cost_code`, found in the `key` field.